**I typed `python orchestration_mode.py audit the logging code` and Claude's orchestration mode example ignored most of my sentence. What does it read?**

Only the first command-line argument. The Python script, which demonstrates fanning work out to parallel Claude subagents, chooses its task like this:

```python
task = (
    sys.argv[1]
    if len(sys.argv) > 1
    else "Explore the current directory, then give a thorough review: what it does, "
    "code-quality issues, and concrete improvements."
)
```

Without quotes, `sys.argv[1]` held just `audit`. Wrap the whole request in quotes so it arrives as one argument. If you pass no argument at all, the script falls back to the built-in task shown above and reviews the current directory. Either way, the agents run model-written bash commands on your machine with no sandbox, so launch from somewhere you are comfortable exposing.